**I'm new to this part of the Claude API. When I "get an external key", what kind of thing comes back? Is it an API key?**

No, what comes back is a configuration record. `GET /v1/organizations/external_keys/{external_key_id}`, the Get External Key endpoint of the Claude API, returns an `ExternalKey` object, which is a CMEK external key config belonging to the caller's organization. In the example response the object has `"type": "external_key"`, an `id` of `"ekey_01SDCCSbTxrXDpWc1phhtcfK"`, and a `provider_config` describing an AWS key through a `kms_arn`, a `region` and a `role_arn`. The credential that authenticates the request is separate: on `api.anthropic.com` it goes in the header `Authorization: Bearer $ANTHROPIC_API_KEY`.